Tinyphone is a plugin listed in the Claude marketplace. Its listing says that it keeps only the apps a user chooses on an iPhone belonging to a kid or a parent. The plugin has a requirement on the computer side as well: the user needs Tinyphone for Mac, running on macOS 27. The listing offers an "Add to Claude" link for the plugin.